The head of a security operations team has no shortage of information. Data about potential threats piles up every day, yet her analysts cannot tell quickly which items matter most. Anthropic's case study on Stairwell names this difficulty: security teams are able to gather vast amounts of data on potential threats but struggle to identify the most critical issues fast and act on them. Stairwell, a cybersecurity company, sees the same thing in its own work. "Our number one problem is simplifying and summarizing complex data," said Ben Smith, Stairwell's VP of Engineering. Stairwell uses Claude to analyze and summarize that complex security data.